Deciding when a hiring plan should go ahead, be held or be cancelled needs explicit triggers, and one sample report in Anthropic's claude-cookbooks repository sorts them into three tiers. Revenue growth under 10% for 2 consecutive months, runway below 15 months or customer churn above 5% in a single month falls under "PAUSE if". Negative revenue growth, runway below 12 months or a critical engineer resignation falls under "ABORT if". The "GO if" list adds management hiring, fundraising progress, retention and cash balance. These illustrative conditions for the made-up TechStart Inc appear in `hiring_decision.md`, from the Claude Agent SDK chief of staff agent example.